**Disabling a Claude Code plugin that another plugin needs**

Disable is refused in Claude Code when another enabled plugin still needs the one you named. This follows from plugin dependencies: a plugin from a marketplace can declare other plugins that it depends on. Along with refusing, Claude Code prints a chained command, and running it disables both plugins in the right order.